**Q: I see Net Debt in parentheses in the credit section of a model built with the 3-statement-model skill from anthropics/financial-services. That means the company has a net cash position, doesn't it?**

Yes. The skill's formatting reference puts negative Net Debt in parentheses and says that this indicates a net cash position.

The reference also fixes how the rest of the credit metrics look. Leverage multiples are shown to 1 decimal with an "x" suffix, for example 2.5x. Percentages are shown to 1 decimal with a "%" suffix. The block carries a bold header reading "CREDIT METRICS", and a thin border runs above it as a separator line. These rules are in `references/formatting.md`, within the model-builder agent plugin of Anthropic's repository.